**In my experience, `localhost` inside a container means that container. How can cloudflared reach the MCP tunnel proxy at `localhost:8080` when they're separate services?**

The two share a network namespace. In the Docker Compose file for MCP tunnels on Claude Platform (research preview), the `cloudflared` service, which runs the tunnel and forwards incoming requests, includes these settings:

```yaml
cloudflared:
  command: tunnel --no-autoupdate run --url http://localhost:8080
  network_mode: "service:mcp-proxy"
```

The `network_mode: "service:mcp-proxy"` line puts cloudflared inside the network namespace of the `mcp-proxy` service. As a result, `localhost:8080` in the cloudflared container arrives at the proxy, which listens on `:8080`. Both reference compose files, with and without programmatic access, carry this setting.